**Checking a model ID before relying on resumption**

Before code depends on continuing a turn that paused, compare its model ID with the supported list. The one Haiku entry is `claude-haiku-5-5`, and the one entry with a version 4 number is `claude-opus-4-8`. Opus also has `claude-opus-5`, `claude-opus-5-5` and `claude-opus-5-6`, while Sonnet has `claude-sonnet-5`, `claude-sonnet-5-5` and `claude-sonnet-5-6`. The remaining six are `claude-fable-5`, `claude-fable-5-1`, `claude-fable-5-2`, `claude-mythos-5`, `claude-mythos-5-1` and `claude-mythos-5-2`. These are the models supported by Resumable Messages, a Claude Platform beta that uses the header `resumption-2026-10-08`.